Priya, an in-house employment lawyer at a software scaleup, has a kickoff note for the company's first hire abroad. Under next steps it says only "get finance involved," and she knows that line will sit unanswered for weeks.

The international-expansion skill in the employment-legal plugin of Anthropic's claude-for-legal repository addresses this in Step 3, "Cross-functional triggers." For each function that has to be brought in, Claude is told to state two things: what that function needs to do, and the specific questions legal should ask it. The instruction is blunt: do not just say "loop in finance." Instead, "Draft the ask."

The skill's reasoning is that nobody owns the full picture of international hiring, since legal, finance and HR each know only their part. Priya reaches the skill through `/expansion-kickoff` or `/expansion-update`, because it is not invoked directly.